A game studio signs its developers in to Google Cloud from inside Claude Code, using in-app Google sign-in configured in the Enterprise Admin Console. Mateo, the studio's admin, had trimmed the list of OAuth scopes. Now a developer sends him a screenshot that says she's signed in but doesn't say as whom.

Running `/status` in Claude Code shows the **Google Cloud sign-in** row. With in-app Google sign-in, that row normally has three parts: `signed in`, `accounts.google.com`, and the developer's Google account. The account part depends on scopes when an admin has filled in **Google OAuth scopes** on the **Connection** page. In that case the row shows the account if the scopes include `openid` and `email`. Mateo should check that field for both values if he wants the account to appear.